A backup test in self-hosted Claude Managed Agents loads a database backup into a second database, `<database>_restored`, and then deletes that database. Its purpose is to check the backup before you depend on it. The pass condition is a load with no error, and your deployment keeps running the whole time.